Among the new capabilities of Claude Opus 5.6 are two that concern motion and physical objects. The first is construction through code: the model can write programs that produce 3D scenes, simulations, and animated explainers. The second is reasoning about physical parts, where Claude Opus 5.6 can work out how the pieces fit together and how they operate with one another.